**Our design doc for a Rust agent lists "SDK tool runner, refusal fallback middleware, MCP helpers" as dependencies. Can I sign off on it?**

Not as written, because the beta Anthropic Rust SDK has none of those three helpers. Each line needs its substitute:

| Listed in the doc | Replace with |
|---|---|
| Tool runner | A manual tool-use loop that you write |
| Refusal fallback middleware | Server-side `fallbacks` |
| MCP helpers | The MCP connector, or declaring the MCP server's tools as your own |

The middle row has an exception. Server-side `fallbacks` isn't present on every platform, and where it is missing, your own code has to retry a refused request on the fallback model. Have the doc name the platform so that this work is planned.